**Timeline: Anthropic's test impact analysis service, from first strain to stable redesign**

Anthropic's test impact analysis service, also called test selection, decides which tests run on each pull request (PR). A "listener" records the results of every continuous integration (CI) run, and a "selector" reads that history to choose tests. Sachin Malhotra described the service's path to redesign in an article dated September 14, 2026.

- **October 2025.** The service showed signs of strain, and the team was paged two days straight. The first patch doubled the cores running it.
- **February 2026.** CI growth strained the service again. Each package's state was split into a shard with its own worker, which bought 29 days.
- **March 2026.** The process reached its memory limit by mid-afternoon on most weekdays. Restarting bought less than a day.
- **Redesign.** One engineer spent three weeks on a design in which stateless listener workers append results to a journal in an in-memory data store.
- **Tuning.** The journal and the number of workers still had to be sized, and Malhotra says Claude did this largely autonomously.
- **After cutover and tuning.** The hourly maximum of queued, unprocessed job-result events was flat. Under the old design, a backlog had built up most days and grown week over week. Malhotra reported in September 2026 that the service had remained stable since.

Malhotra also wrote about what he would change if he were sent back to October 2025. His first change would be to account for "the AI exponential." In his account, CI jobs increase exponentially as the average number of agents per engineer rises and as accelerated PR approval becomes more sophisticated.